**Q: I make my landing pages in Unbounce. Is there anything for Claude that works with Unbounce pages directly?**

Yes. The Claude marketplace lists a plugin called Unbounce Landing Page Builder, at claude.com/marketplace/plugins/unbounce-landing-page-builder. Its stated purpose is to "author and manage Unbounce landing pages through Unbounce MCP," so it covers both writing pages and managing them. Unbounce MCP is the set of Unbounce tools that the plugin works through, and the plugin reaches it with a connector to mcp.unbounce.com. The listing has an "Add to Claude" button for adding the plugin.